**When Claude Max subscribers could first use Claude Code**

People with a Claude Max subscription were able to use it for Claude Code starting on May 1, 2025. That was three weeks before Claude Code became generally available on May 22, 2025, and about a month before Claude Pro subscriptions gained the same ability on June 4, 2025. The release that added Claude Max support was version 0.2.96.